`/context`, run in a fresh Claude Code session, shows what is already loaded before the user has typed anything: the tool definitions, the system prompt, `CLAUDE.md`, and whatever else loads at startup. Lydia Hallie's article "Maximizing the value of your Claude Code sessions" pairs the check with three pieces of advice. Keep `CLAUDE.md` to specific instructions, move workflow-specific instructions into skills, which are loaded only when used, and switch off any MCP server the session does not need with `/mcp`.